**Comparison: card tools and Open Finance tools in the PicPay plugin**

PicPay's plugin listing on the Claude marketplace (claude.com/marketplace/plugins/picpay) appears under the tagline "PicPay. Seu próximo banco.", Portuguese for "PicPay. Your next bank.", and has an "Add to Claude" option. PicPay presents the plugin there as a direct integration of artificial intelligence with its core banking. Two groups of listed tools mention cards or transactions and have names similar enough to be confused.

| | Card tools | Open Finance tools |
|---|---|---|
| Prefix | `cards` | `open_finance` |
| Number listed | 5 | 4 |
| Names ending in `_list` | `cards_list`, `cards_invoices_list`, `cards_invoice_transactions_list` | `open_finance_connected_accounts_list`, `open_finance_prepaid_transactions_list`, `open_finance_credit_card_transactions_list` |
| Names ending in `_get` | `cards_invoice_get`, `cards_invoice_summary_get` | `open_finance_prepaid_balance_get` |

Both groups have three `_list` names. The card group has two `_get` names, and the Open Finance group has one.

The vocabulary differs between them. Four of the five card identifiers contain the word invoice, which no Open Finance identifier uses. The Open Finance names refer instead to connected accounts, prepaid transactions, credit card transactions and a prepaid balance.

The word transactions occurs in both groups: once among the card tools, in `cards_invoice_transactions_list`, and twice among the Open Finance tools, for prepaid and for credit card.

One spelling detail matters when typing these names. The plural `invoices` appears only in `cards_invoices_list`, while `cards_invoice_get`, `cards_invoice_summary_get` and `cards_invoice_transactions_list` use the singular.